**How does a client actually point at a skill file on an MCP server?**

By URI. In the Model Context Protocol (MCP) Skills Extension, SEP-2640 (created 2026-04-23), a skill is a directory of files containing agent instructions, and every file in that directory is exposed as its own MCP resource. The conventional URI scheme is `skill://`. A skill named `git-workflow`, for example, has its main file at:

```
skill://git-workflow/SKILL.md
```

Since skills are addressed by URI, a client that knows the address may read the resource directly. The `skill://` scheme is a convention that servers SHOULD use. SEP-2640 is a Final, historical record, and the current MCP specification governs if the two differ.